**To cut latency, can I pass the text I've collected from Managed Agents live previews straight to the next step of my pipeline instead of waiting?**

Don't. Live previews in Claude Managed Agents, the `event_delta` events that carry assistant text while the model is generating, are best effort. Under load the server may shed deltas for an event, so the text you have collected can stop short of the real reply. An accumulated preview should never be treated as the final message.

Wait for the buffered `agent.message`, which arrives complete even when deltas were shed. Match it to the preview by `id`, discard the accumulated text, and feed the message's content to your next step. If the turn errors or is interrupted, that buffered event may never arrive, so close any unreconciled preview when `span.model_request_end` appears.